Before next quarter's planning meeting, a finance director at a software company asks the growth team how much to put into ads and how much into unpaid search. He distrusts plans that treat past averages as a promise about additional spending.

The `attribution-budget-decisions` skill fits this request. It belongs to Attribution PPC & Organic - Automations.app, a plugin of 16 read-only skills in the Claude marketplace, and it is intended for use when paid and organic investment recommendations are the primary task.

According to its description, the skill translates observed performance into a bounded plan. While doing so, it separates observed averages from incremental projections. The director can therefore tell which figures record what was observed and which are projections. His team gets the skill by selecting "Add to Claude" on the plugin's marketplace page.